Why does the log of a self-hosted Claude Managed Agents server lack the error message behind a `4xx` or `5xx` response? Those messages are left out by default. Including them has a side effect: values submitted by clients may be quoted inside the messages and so appear in the log. The switch is the boolean `logging.errors`, which starts as `false`. Change it to `true` in the settings file, or use `CMA_LOGGING__ERRORS` in the server's environment.